The `ant` CLI is Anthropic's command-line tool for working with the Claude API from a terminal. It exposes every API resource as a subcommand, so the Messages API, for example, is reached through `ant messages create`. Around those subcommands the tool adds three conveniences: formatting of output, filtering of responses, and request input read from YAML or JSON files.